**Q: Does clean-data-xls always run Python, even when I'm working inside Excel?**

No. The clean-data-xls skill in Anthropic's anthropics/financial-services repository picks its tooling by environment. When running inside Excel as an Office Add-in, it tells Claude to use Office JS directly, through `Excel.run(async (context) => {...})`. Cell contents are read via `range.values`, and formulas for helper columns (extra columns beside the original data) are written like this:

```js
range.formulas = [["=TRIM(A2)"]]
```

The decision between overwriting in place and using a helper column still applies inside Excel. Python is for the other case: when operating on a standalone .xlsx file, the skill tells Claude to use Python with openpyxl.